**Reference: Anthropic SDK middleware syntax by language**

A middleware in the Anthropic SDK can be written as a function. Among its parameters are the outgoing request and the next handler, which is either the following middleware or, at the end of the chain, the handler that sends the request with the HTTP client. Two pieces of syntax differ by language: how a middleware forwards a request to the next handler, and how several middleware are registered when the client is created.

| Language | Forward the request | Register two middleware |
|---|---|---|
| Python | `call_next(request)` | `middleware=[first, second]` |
| TypeScript | `next(request)` | `middleware: [first, second]` |
| C# | `next(request, cancellationToken)` | `Handlers = [first, second]` |
| Go | `next(req)` | `option.WithMiddleware(first, second)` |
| Java | `nextClient.execute(request, requestOptions)` | `.addInterceptor(first).addInterceptor(second)` |
| PHP | `$next($request)` | `'middleware' => [$first, $second]` |
| Ruby | `call_next.call(request)` | `middleware: [first, second]` |
| Rust | `next.run(request)` | `.middleware(first).middleware(second)` |

Some differences are easy to miss when moving between languages. The C# and Java forwarding calls take a second argument: `cancellationToken` in C# and `requestOptions` in Java. Java and Rust register by chaining one method call per middleware, and Go passes the middleware as separate arguments to one option. C# names its list `Handlers`, while Java uses the word interceptor.

In all eight languages, the forwarding call divides the function in two. Statements ahead of it execute while the request is heading out, and statements behind it execute as the response returns. The middleware then returns the response it got from that call, or a substitute.